**Pausing between batch status checks in Rust**

A polling loop for a Claude message batch sleeps, for example for 60 seconds, before it retrieves the batch again. With the Claude API Rust SDK and the Message Batches API, that pause is written as an awaited tokio call:

```rust
tokio::time::sleep(std::time::Duration::from_secs(60)).await;
```

This function depends on tokio's `time` feature, so the project has to enable it. The Cargo command that does so is:

```bash
cargo add tokio --features time
```